Data, access and infrastructure are what more often block an enterprise agent project, and the difficulty of building the agent is rarely the cause of delay. Alexander Bricken makes this argument in a Claude Platform article dated December 14, 2026. The piece appears in Notes from the Field, the Anthropic series in which forward deployed engineers and technical deployment leads pass on best practices from real customer deployments, and its title is "Don't let infrastructure slow down your agent build."